Three gaps can leave an application unaware that a Claude Managed Agents resource changed. The change may have happened before anything subscribed to that event type, since there is no backfill. It may have fallen in a period when the endpoint was disabled, since there is no replay. Or every delivery attempt may have failed, after which the event is dropped without notice. Because webhooks keep no durable record, the remedy is reconciliation, which means listing or fetching the resources themselves.